Every agent run needs a place to happen, and Claude Managed Agents gives two choices for it. Work can run in an Anthropic-managed cloud sandbox, or in a self-hosted sandbox on infrastructure that belongs to the developer. That choice is recorded separately from the agent's model, system prompt and tools, in the concept called the environment. Sessions in this beta product reference an environment configuration when they launch.